**Claude Code and Slack: the December 2025 launch**

On December 8, 2025, Anthropic introduced a way to delegate tasks to Claude Code directly from Slack. The feature was released in beta as a research preview, and its purpose was to move context from Slack conversations into coding sessions.

Anthropic's reasoning began with where engineering information accumulates. In the company's words, "The critical context around engineering work often lives in Slack, including bug reports, feature requests, and engineering discussion." The integration connects those conversations to the place where code gets changed. When a bug report appears or a teammate needs a code fix, a user can tag Claude in Slack, and a Claude Code session is spun up automatically using the surrounding context.

The feature was built on something that already existed. Anthropic had a Claude app for Slack before this launch, and the new functionality expanded that app by allowing Claude to relay tasks to Claude Code on the web. Two pieces therefore work together. The Claude app for Slack is where a person makes the request, by mentioning @Claude. Claude Code on the web is where the task is relayed and the coding session is created. Anthropic described the path between them as going "from discussion to implementation."